Start, Build, and Scale are the names of the three Claude API usage tiers that Anthropic announced on June 26, 2026. They replaced a larger set of tiers, leaving organizations with fewer to keep track of. The same announcement raised Claude API rate limits, and an organization can see which tier it is on in the Claude Console.